**Q: So here's what I keep wondering. If I let Claude go digging through my tools for a prospect's statements, how is it supposed to treat what it finds? I'm using the prospect intake workflow in Claude for Financial Advisors.**

The prospect-intake skill in Anthropic's Claude for Financial Advisors plugin tells Claude that a prospect's files are confidential, and it attaches two rules to that. Claude is to read only the files confirmed as belonging to the prospect. It is also to carry into the outputs (the prospect summary, the analyst handoff and the "what to expect" memo) only what those outputs need. Both rules apply whichever way the files arrive, whether Claude finds them in connected tools or you upload them in the chat.